**When to set `default_config.enabled` to `false`**

Setting `default_config.enabled` to `false` on an `mcp_toolset`, then enabling tools one by one in `configs`, suits two situations in Claude Managed Agents (beta). In the first, a Model Context Protocol (MCP) server exposes many tools and the agent needs only a few. In the second, tools added by the server operator should stay off until you review them.

```json
{
  "type": "mcp_toolset",
  "mcp_server_name": "github",
  "default_config": { "enabled": false },
  "configs": [{ "name": "list_issues", "enabled": true }]
}
```